**Plan mode in Claude Code**

Plan mode is the Claude Code mode for scoping work before any code gets written. Claude is told to do its research without editing your source files. It reads the code, works out what needs to change, and gives you a plan to review. For a long task, such as a refactor spanning many files, plan mode is the first step, ahead of execution and of any steering during the run.